**I kept looking for `client.sessions()` in the Anthropic Rust SDK to start a Claude Managed Agents session. Where is it hiding?**

Go through the beta namespace: the path is `client.beta().sessions()`. The Managed Agents methods are all under `client.beta()`, and they add their beta header themselves. Creating a session is an async call that takes a `SessionCreateParams`, which names an agent and an environment by ID. Both have to exist already.

```rust
use anthropic::types::beta::sessions::SessionCreateParams;

let params = SessionCreateParams::builder()
    .agent(&agent_id)
    .environment_id(&environment_id)
    .build();
let session = client.beta().sessions().create(params).await?;
```

Agents are persistent, so create one during setup, store its ID and reference it from each session. If you connect through a cloud platform's client, only `platforms::aws` and `platforms::google_cloud` have these methods.